A `null` program value is one of two things a key can hold in the `programs` field of a Claude Platform user profile, the other being an object with a `status`. It indicates that Anthropic has no status to report for that program on this end customer's profile. If Anthropic hasn't enabled programs for the platform's organization, no key holds anything else, as in this abbreviated example:

```json
{
  "programs": {
    "cyber": null,
    "efs": null
  }
}
```